`agent.message`, `agent.tool_use` and `session.status_idle` are three event types to handle when streaming a Claude Managed Agents (beta) session. The first holds blocks in `event.content`, the second names the tool in `event.name` (for example `write` or `bash`), and the third means the agent has finished. In Python, with `stream` from `client.beta.sessions.events.stream(session.id)`:

```python
for event in stream:
    match event.type:
        case "agent.message":
            for block in event.content:
                if block.type == "text":
                    print(block.text, end="")
        case "agent.tool_use":
            print(f"\n[Using tool: {event.name}]")
        case "session.status_idle":
            print("\n\nAgent finished.")
            break
```